**Q: One of my MCP servers in `claude_desktop_config.json` needs a variable. Do I add it to my saved environment in the Code tab like any other?**

No, this case has its own procedure in Claude Desktop. A saved local environment is the usual place for a local session's variables, but a variable for an MCP (Model Context Protocol) server defined in `claude_desktop_config.json` goes in that server's own `env` block. Follow this order:

1. Quit Claude Desktop.
2. Set the variable in the `env` block of that server's entry in `claude_desktop_config.json`.
3. Reopen Claude Desktop.

Note that quitting comes first: Desktop should be closed while you make the edit.